**Lifetime of a fallback credit token**

A token from Claude's fallback credit beta (`fallback-credit-2026-07-01`), which a retry redeems after a refusal, lasts 5 minutes. Once that time has passed, a retry that still carries it gets a 400 `invalid_request_error` reading `fallback_credit_token: has expired; retry without it`. As the message says, the way forward is to remove the token and send the retry to the fallback model without one.